**Q: My guess is that the Slack plugin's `find-discussions` command just runs a keyword search on whatever topic I give it. Correct?**

Not quite, because the keyword search comes second and is conditional. The `find-discussions` command, part of the partner-built Slack plugin in Anthropic's knowledge-work-plugins repository, tells Claude to search for matching messages with the `slack_search_public` tool. The first attempt phrases your topic as a natural language question, with the aim of getting semantic results. If those semantic results are sparse, the command has Claude follow up with a keyword search built from key terms in the topic. The order is therefore a question-style search first, then keywords as a fallback when the first pass returns little.